Combining data sources gives Claude more context for sales battlecards, the reference cards that a team keeps on each competitor. A user can connect a CRM for sales data, Google Drive for competitive research documents and Slack for team discussions about competitor challenges. Claude finds patterns across all three and creates richer battlecards. For example, if the Slack #sales channel mentions DataGuard's implementation delays and the CRM notes confirm them, Claude emphasizes that vulnerability.